A constraint violation stopped the nightly load at an airline-catering company whose warehouse table holds Claude Enterprise spending. Three columns were declared `NOT NULL`, and some incoming rows had no value for them.

The data is valid. On December 22, 2026, the `model`, `product` and `context_window` fields in Claude Enterprise cost and usage reports became able to hold `null`. The change applies to data from November 1, 2026 (UTC), and it covers both the Usage and Cost Analytics API and the Claude Enterprise Analytics API. Integrations need to accept these values.

For the company's own PostgreSQL table, here called `claude_costs`, the fix is to relax the columns:

```sql
ALTER TABLE claude_costs
  ALTER COLUMN model DROP NOT NULL,
  ALTER COLUMN product DROP NOT NULL,
  ALTER COLUMN context_window DROP NOT NULL;
```

Parsers and grouping queries that read these three fields should tolerate `null` as well.